Staying on AWS is the only constraint a cinema chain gave its developer. She is building a showtime-planning chat now and a Managed Agents version later, and both should let Claude build on its earlier reasoning.

AWS has three routes to Claude, and their listings for preserved thinking (the rules for which returned thinking blocks a model can use) differ:

| Route | Models listed | APIs listed |
| --- | --- | --- |
| Amazon Bedrock | 4 | Messages API |
| Amazon Bedrock (bedrock-runtime) | 9 | Messages API |
| Claude Platform on AWS | 7 | Messages API and Managed Agents |

Only Claude Platform on AWS lists Managed Agents, so it fits her two-stage plan. Its seven models are Claude Fable 5.2 and 5.1, Claude Opus 5.6 and 5.5, Claude Sonnet 5.6 and 5.5, and Claude Haiku 5.5. For the widest model list with the Messages API alone, Amazon Bedrock (bedrock-runtime) is the route.